**`url_sources.client_tool_results` (Managed Agents `web_fetch`)**

`client_tool_results` is a member of `url_sources`, the object in a Managed Agents `web_fetch` tool config that lists where fetchable URLs may originate. It controls which custom tools' results contribute URLs that may be fetched. The value is a `BetaManagedAgentsWebFetchURLSourceToolFilter` or null. Null appears when the field was not set, and it allows the results of every custom tool. The field is part of the agent object returned by the Claude API's Create Agent endpoint, `POST /v1/agents`, which is in beta and requires `managed-agents-2026-04-01` in the `anthropic-beta` header.